# Design note: sequencing a large Claude apps gateway rollout

**Trigger.** Developers move to the Claude apps gateway when administrators push `forceLoginGatewayUrl`, `forceLoginMethod`, and `parentSettingsBehavior: "merge"` as managed settings, either by MDM or by writing each operating system's `managed-settings.json`. The gateway must be serving first. From then on Claude Code refuses a leftover API key or claude.ai login as a sign-in, so the push and the sign-in instructions are scheduled together.

**Risk.** Sign-in limits apply per client IP address. A crowd collapses onto few addresses in two ways: a load balancer absent from `listen.trusted_proxies` makes everyone look like that one address, and NAT or VPN egress groups many people behind a handful. Listing the load balancer, where it belongs in that setting, comes first. Raising `rate_limits` follows only if addresses remain shared.

**Sizing rule for each `max`.** Take developers divided by shared egress addresses, estimate how many of those sign in during one `window_seconds` period (10 minutes by default), and double the estimate for retries and for people using both Claude Code and Claude Desktop. With 1,200 developers, 2 addresses, and an even 30-minute sign-in period, that is 600 per address, 200 per window, and a `max` of 400.

**After the rollout.** The identity provider decides the next step. If it issues refresh tokens, Claude Code renews sessions silently and both limits can come down again. If it does not, developers repeat the sign-in every `session.ttl_hours`, so both limits stay raised and must be large enough for those repeats too.